Leaving the `x-api-key` header off a request for the Claude Desktop configuration does not produce `401`. Neither does sending a malformed key. In both cases the Admin API endpoint `https://api.anthropic.com/v1/organizations/desktop_config` responds with `404`. Status `401` is what you see for a key that is expired, disabled, deleted, or unknown. A script that receives `404` should therefore check the header and the key's format, along with the other causes of that status: a key from another organization, or no saved configuration on a read.